What name does Idira give a workload? A developer at a sheet-music marketplace needs it to tell Claude Platform which caller to admit.

The name is the SPIFFE ID, built by filling in the node group's template in Idira Secure Workload Access (SWA). The defaults:

- Kubernetes: `spiffe://<trust-domain>/<node-group>/ns/<namespace>/sa/<service-account>`
- Unix hosts: `spiffe://<trust-domain>/<node-group>/workload/<identifier>`

In the file-based Workload Identity Federation setup for the Claude API, spiffe-helper fetches the identity token and writes it to a file. SWA identifies spiffe-helper itself, so the placeholders take the values for where the helper runs. On Kubernetes, those are the pod's namespace and its Kubernetes service account, giving an ID like `spiffe://prod.example.com/k8s-nodegroup/ns/my-namespace/sa/my-service-account`. A node group with a custom template won't follow these defaults.